**Q: How does the subpoena-triage skill in Anthropic's litigation-legal plugin decide what kind of subpoena it is dealing with?**

The subpoena-triage skill, part of the litigation-legal plugin in Anthropic's claude-for-legal repository, sorts a served subpoena into one of five types. They are a third-party document subpoena (civil), a third-party deposition subpoena, a party subpoena, a regulatory civil investigative demand (CID), and a grand jury subpoena. The skill notes that each type comes with different rules. For that reason, the specifics have to be confirmed against the forum's rule, which the skill tells Claude to research in its Step 0, before analyzing the subpoena.